**Devin's development in sequence, as Cognition's leaders told it to Anthropic**

**Early 2024.** Cognition, a North American software startup that is a Claude Platform customer, launched Devin, one of the first AI software engineers. Its AI engineers have been deployed across enterprises that include Goldman Sachs, Mercedes-Benz, and the US Army.

**Before today's frontier models.** CEO Scott Wu identified consistency as the primary failure mode of this period. Output quality degraded over long contexts and variance was high, so although some runs worked, agents were not reliable enough to trust autonomously.

**2024, the release of Claude Sonnet 3.6.** Cognition measures models with its own internal evals, or tests. Wu said they include one for mechanically editing a file, one for finding the right codebase files for an issue the user described, and end-to-end evals of what a software engineer would be expected to do. Claude Sonnet 3.6 delivered the biggest leap Cognition had seen in that benchmark score. After the company adopted the model internally, merged PRs (pull requests) per week increased 3.5x. Wu's explanation was that there were "so many more tasks you could start to work with that model on."

**At the time of the Q&A.** Co-founder and CPO Walden Yan put Devin usage at up at least 7x "since late last year," offering the figure as his estimate. Part of the rise came from new use cases like debugging and security scanning, he said, and part from greater long-horizon consistency, which means people can let agents run longer and trust them. Wu said a lot of Cognition's engineering work still goes into trajectory monitoring, which is detecting when an agent is going off track and steering it back.